Claude for Android is installed in three steps. First, open the Play Store on the Android device. Second, search for "Claude by Anthropic." Third, click "Install" on the app listing, which starts the download. If the search does not find the app, the cause may be an unsupported region, an unsupported device, or an Android version below 8.0 Oreo.